**Q: A colleague said that quotes in the Claude for Healthcare contracts skill are checked by the database itself, except for things like table cells. Did she get that right?**

She did. Schema triggers verify exact citations against `documents.content` at insert time, and citations are immutable once inserted. On that basis, the skill's README says a fabricated verbatim quote structurally cannot exist. The narrow exception is the `judged` citation, used for non-contiguous evidence such as table cells. These are model-attested, with a recorded audit reference, rather than substring-verified. To tell which kind a given citation is, look at `citations.kind`.